**Requests that succeed but cost too much after a Claude migration**

An error gets noticed, while an inflated bill on successful requests can go unseen. A measured Claude migration showed both cases. One dated thinking shape was rejected and had to be re-authored, but another ran everywhere and simply raised cost, with nothing compelling anyone to spot the problem. The second, more harmful case was the period-correct form of the legacy thinking configuration.